A member with no limit for one period is not necessarily uncapped in the Claude API's beta organization API. Periods resolve independently, so a `null` limit in a daily row says nothing about whether a weekly or monthly limit holds. When a limit does apply, it is written as a non-negative integer decimal string in the currency's minor unit; a $500 limit in USD appears in cents as `"50000"`. The field that holds this value is `amount` on the `BetaSpendSummary` object.